**Counting subagents in a Claude Code mod without double counting**

A subagent that has finished or stopped can run again, for example after Claude messages it with the `SendMessage` tool. From Claude Code v2.1.299 onward, that second run triggers a mod's `agent.spawn` hook too, so a tally of every event includes the same subagent more than once. Resumed runs can be told apart by a field on the event object `e` with this shape:

```js
{ agentId }
```

The field is `e.resume`, and a counting hook should ignore events where it is set.